**Q: I'm working through the Claude Cookbook "Retrieval augmented generation" guide. When it grades my RAG pipeline's answers end to end, what does the grader actually send back?**

The end-to-end evaluation in that guide (published July 2, 2024) uses a Claude model as a judge, Claude 3.5 Sonnet in the recorded run. For each question, the judge compares the Generated Answer, which is what the RAG pipeline produced, with the Correct Answer, which is the reference. It returns its verdict as XML:

```xml
<content>
<explanation>...</explanation>
<is_correct>true</is_correct>
</content>
```

The `explanation` element holds the judge's reasoning in prose, and `is_correct` holds the verdict, `true` or `false`. Because the recorded run used older models, expect different absolute scores when you re-run the evaluation on current ones.